**We're about to let more engineers publish Agent Skills. What should be set up beforehand if we want to see later who added or removed what version?**

Turn on your organization's Compliance API first. While it is on, its Activity Feed records the creation and deletion of Skills and of Skill versions. The record covers changes made in the Claude Console, through a CLI sign-in, or with a Developer API key.

Timing matters because recording is not retroactive. Any Skill operation that happens while the Compliance API is off is never logged and cannot be recovered afterward, so enable it before your engineers start publishing and before you rely on the feed as an audit trail. On Claude Platform on AWS and on Claude Models on Google Cloud (Anthropic managed), auditing Skills API requests also means turning on the cloud provider's logs.